Finding one specific piece of information across a team's full history of meetings is the purpose of an agentic search feature described in an Anthropic customer case study. Alongside that search, processing pipelines convert each meeting conversation into outcomes that are clear and can be acted on. Both capabilities belong to Circleback, the meeting intelligence platform that runs on Claude.